**`CLAUDE_CODE_SIMPLE_SYSTEM_PROMPT`**

`CLAUDE_CODE_SIMPLE_SYSTEM_PROMPT=0` makes Claude Code give every model the full system prompt. Without it, model names that Claude Code does not recognize get a shorter system prompt. Version 2.1.330 extended that treatment to unrecognized names containing "sonnet" or "haiku", which now use the shorter prompt like any other unrecognized name.

```bash
CLAUDE_CODE_SIMPLE_SYSTEM_PROMPT=0 claude
```